# Deciding what to check before moving to Claude Code 2.1.339

Some changes in Claude Code 2.1.339 need preparation, and others only alter what to expect. These four cases help sort them.

**You operate a self-hosted runner.** Prepare first. The handling of `--trust-workspace false` is a breaking change, so ahead of the update the host's `settings.json` should hold the allow rules, folders (as full paths), sandbox hosts and model that sessions need. If a wrapper script forwards only a fixed list of variables, extend that list with `SESSION_INGRESS_URL`, `CLAUDE_RUNNER_API_BASE_URL` and `CLAUDE_CODE_RUNNER_FORWARDER_ORIGIN`.

**You rely on computer use on a Mac.** Confirm the operating system version, because macOS 14 is now the minimum. Also compare the apps you need against the Claude desktop app's denied apps list, since computer use refuses apps found there.

**You keep Code Mode sessions.** Think before resuming one in a place where Code Mode is off. Such a resume used to be refused; now the session usually moves to the ordinary tools permanently. Where Code Mode is on, it now supports Remote Control, `/background` and `/fork`.

**You run cloud sessions that reach a usage limit.** Be aware that a recent fix is gone. Version 2.1.337 had addressed repeated refused requests in that situation, but the fix could cause Claude to start up again after Stop was pressed, and 2.1.339 reverted it for that reason.